**Is there something in Anthropic's knowledge-work plugins that helps with writing docs? Where would I find it?**

Yes. The Engineering plugin in Anthropic's GitHub repository anthropics/knowledge-work-plugins includes a skill named `documentation`, defined in the file engineering/skills/documentation/SKILL.md. A skill here is a piece of domain knowledge that Claude draws on. This one exists to write and maintain technical documentation, and its stated aim is to produce clear, maintainable documentation for different audiences and purposes. The plugin is primarily designed for Cowork, Anthropic's agentic desktop application, though it also works in Claude Code. You install it with:

```bash
claude plugin marketplace add anthropics/knowledge-work-plugins
claude plugin install engineering@knowledge-work-plugins
```